# Troubleshooting a Stalled AI Rollout

These entries apply Claude Academy's framework for AI-fluent organizations, whose levers are mindsets (beliefs about AI), skills (ability to complete complex tasks with AI) and access (what people can use).

**Symptom: people have turned cautious.**
Check what the rollout emphasizes. A focus on what people don't know yet makes them cautious. Experimentation and exploration follow when the rollout starts from what they already do well and applies those strengths to new tools. Professional excellence was the top answer when Anthropic asked people what they hoped for with AI.

**Symptom: nobody retests what AI failed at before.**
The belief that "today's AI is the worst you'll ever use" probably hasn't taken hold. Without it, people's ideas of AI's capability freeze in time and innovation stalls. With it, they return to old assumptions, test them again and try new things. It is the mindset to start with if you can focus on only one.

**Symptom: attitudes on the team seem inconsistent.**
This is common. The framework names seven mindsets to look for, and people often hold several at once and shift back and forth over time. The seven are a working list, given how fast AI is changing.

**Symptom: people are willing and capable but blocked.**
Go through the four layers of access:

1. Models: which ones can people reach, and how capable are they?
2. Harnesses: what scaffolding surrounds the model, such as agents and tool permissions?
3. Surfaces: where does AI show up, from a chat window to existing work tools?
4. Features: what is switched on, such as memory, projects or connections to your data?